**Two kinds of gap in local session history**

Missing material from Claude Enterprise users' machines can take two forms in the Compliance API. A whole conversation may be absent because it ended before capture started for the organization, leaving no captured call to list. Alternatively, the conversation is present but certain messages are marked unavailable; Anthropic's data-handling policies withholding content is one reason for that. The first gap follows from the rule that at least one captured call is needed to appear in the local session list, `GET /v1/compliance/apps/sessions/local`.